Aiko, a graduate student building simulation code, wants one of her tasks handled by a different model than usual. The work stops with "Additional usage credits are required", and she suspects a bug.

The message comes from Claude Code Projects (public beta), where Claude coordinates work in a project conversation and runs each task as a thread. It appears when a thread or the conversation makes a request that the plan covers only with usage credits, and usage credits aren't turned on. Asking for a model the plan doesn't include is one example, and asking for a context size outside the plan is another.

Usage credits need to be turned on or bought for the request to go through. When they are available, Aiko sends another message to retry.